Grace's manager asked a fair question about her chart-making Agent Skill: would the agent have drawn the same chart without it? Grace had only ever looked at results with the skill loaded, so she could not answer.

The core pattern of Agent Skills evals (structured tests of a skill's output) addresses this directly. Each test case, which is a prompt with an expected output and optional input files, is run twice: once with the skill and once without it. The second run is the baseline to compare against. A previous version of the skill can serve as the baseline in place of no skill.

Grace takes each prompt from `evals/evals.json`, runs it both ways, and saves results into `with_skill/` and `without_skill/` directories. Comparing each pair shows her manager whether the skill does better than no skill at all.